Who keeps track of expiry dates once an MCP tunnel is running? In a Docker Compose deployment on Claude Platform, where MCP tunnels are in research preview, you do. Monitoring and timely renewal are the operator's responsibility whether the install used programmatic access (Workload Identity Federation) or the manual flow. The item to watch is the proxy's server certificate, and its renewal has to happen before it expires.